**"connection refused" from a Claude Code webhook channel**

"connection refused" from `curl`, when testing a Claude Code webhook channel, has two explanations: the port isn't bound yet, or a stale process from an earlier run is holding it. A webhook channel is a research preview MCP server that listens on a local HTTP port and forwards POSTs to Claude. To see what's listening, run:

```bash
lsof -i :<port>
```

If a stale process shows up, stop it with `kill` before restarting the session.